**Troubleshooting: the authorization step fails when signing in with Claude**

Signing in with Claude (a Beta Service) can stop before your app receives an authorization code. The symptom tells you where to look.

**The redirect returns `access_denied`.** Either the person declined or they aren't able to approve this request. Tell them that the sign-in didn't complete, avoid wording that assumes they refused, and offer a different way to log in.

**The same person gets `access_denied` on every attempt.** Some people are unable to approve any sign-in request. One example is a person who belongs only to Claude Enterprise organizations, where one of those organizations has verified the person's email domain. Another login method is what such a person needs.

**An error page appears and nothing redirects to your app.** For a standard authorization request, this has two possible causes. A parameter may be missing or invalid, which you correct in your code. Alternatively, the request may ask for a scope that isn't allowed for your app. Enable that scope from the app's **Permissions** tab or drop it from the request.

**The PAR or token endpoint returns `invalid_scope`.** PAR stands for pushed authorization request, an optional way to submit the request. This error means that the requested scope isn't allowed for your app, and the remedy matches the previous one: switch the scope on under **Permissions**, or stop requesting it.

The same error name means something else on a refresh. There, `invalid_scope` reports that the refresh asked for a scope the person never approved. Omit `scope`, or list approved scopes only.